Researching the regulatory pathway for a device or drug can be done by going straight to the FDA's own databases through explicit URLs instead of running generic web searches. That is the approach specified for Step 1, the research step, of the clinical-trial-protocol skill in the anthropics/healthcare repository that Anthropic publishes on GitHub. The databases named are 510(k), PMA, De Novo, Drugs@FDA, the Orange Book and the Purple Book. This FDA access is described as built-in to the skill, whereas its clinical trials MCP server has to be installed separately.